**Q: A coworker told me the Adspirer plugin for Claude can spot where our ad budget is leaking and even write the ads. Is that accurate?**

Your coworker's description matches what the Claude marketplace listing for Adspirer Advertising Agent claims. The listing says the plugin can find wasted spend, which is the budget leak you mention, and that it can write on-brand ad copy, meaning ad text that fits your brand. It names a third ability of this kind too: auditing conversion tracking, the setup that records when an ad leads to a desired action such as a sale or sign-up. All three are capabilities as the listing describes them: locating wasted ad spend, checking conversion tracking and producing copy in the brand's style.